**How to turn on automatic prompt caching with the Python SDK**

Automatic caching is the one-field way to enable prompt caching in the Claude Messages API. You do not mark any content blocks. You add `cache_control` at the top level of the request, and the system sets the cache breakpoint, the point up to which the prompt prefix is cached, on the last cacheable block.

1. Pass `cache_control` as an argument of `client.messages.create`, beside `model` and `messages`.
2. Print the response's usage.

```python
client = anthropic.Anthropic()

response = client.messages.create(
    model="claude-opus-5-6",
    max_tokens=1024,
    cache_control={"type": "ephemeral"},
    system="You are a helpful assistant that remembers our conversation.",
    messages=[
        {"role": "user", "content": "My name is Alex. I work on machine learning."},
        {
            "role": "assistant",
            "content": "Nice to meet you, Alex! How can I help with your ML work today?",
        },
        {"role": "user", "content": "What did I say I work on?"},
    ],
)
print(response.usage.model_dump_json())
```

3. Append new turns and send the next request with the same argument. The breakpoint advances to the newest cacheable block by itself: earlier content is read from cache and only the added turns are written. There are no markers to relocate.

4. Choose a lifetime. With `{"type": "ephemeral"}` alone, entries get the default 5-minute time to live (TTL). For an hour, billed at 2x the base input token price, send this top-level field instead:

```json
{ "cache_control": { "type": "ephemeral", "ttl": "1h" } }
```

The example uses Claude Opus 5.6, but every active Claude model supports prompt caching, in both its automatic and explicit forms.